A sticky note on the monitor of a solo developer reads "check whether the old model still works." She runs a meal-kit substitution bot on Claude Opus 4.8, and her only test so far has been to send a request each Monday and see whether it answers.

That test shows today's state and says nothing about the future. Claude Platform's Model deprecations page, at https://platform.claude.com/docs/en/about-claude/model-deprecations, gives the lifecycle status and retirement commitments for every Claude model, so she can look up both whether a model is still supported and what has been promised about its retirement.

For Claude Opus 4.8 (`claude-opus-4-8`), the status is Active (legacy), and retirement comes not sooner than May 28, 2027. That date is an earliest bound. The model is still available, although developers should consider migrating to Claude Opus 5.6, the current Opus model.